Approvals in `/claude-api latency-optimize`, the claude-api skill's latency workflow for Claude API applications, are granted separately for spending and for committing. No billed run starts without a yes. If the user names a budget, that budget authorizes all runs that fit inside it and none past it. Committing or switching branches requires asking first. A yes to a sibling workflow, such as `cost-optimize`, merely starts it, and that workflow's sign-offs and billed runs still need their own yes.